**Q: My Zoom Video SDK build on Linux complains "CMake version too old". I assume I need to pull a newer CMake from Kitware's own APT repository. Is that the route?**

Yes. The build-errors guide for the Video SDK on Linux in the Zoom plugin, a partner-built Claude plugin in Anthropic's knowledge-work-plugins repository, installs the latest CMake from Kitware's APT repository. It downloads Kitware's key, passes it through `gpg --dearmor`, and writes it to `/etc/apt/trusted.gpg.d/kitware.gpg`. It then adds the repository, refreshes the package lists and installs CMake:

```bash
# Install latest CMake
wget -O - https://apt.kitware.com/keys/kitware-archive-latest.asc | gpg --dearmor - | sudo tee /etc/apt/trusted.gpg.d/kitware.gpg
sudo apt-add-repository 'deb https://apt.kitware.com/ubuntu/ focal main'
sudo apt update
sudo apt install -y cmake
```

The repository line in these steps names the Ubuntu `focal` release.